Transcript storage and release status are worth checking before a self-hosted sandbox worker starts serving your own tools to Claude Managed Agents. A session is a stateful resource, and its transcript stays until you delete it. Eligibility for zero data retention (ZDR) is absent, the sole exception being self-hosted Managed Agents under Legacy ZDR. As for status, both the Claude API and Claude Platform on AWS offer the feature in beta, and it uses the header `managed-agents-2026-04-01`.